Who can pause an agent on a self-hosted Claude Managed Agents server depends on the credential sent. An administrator or the agent's creator authenticates with a single sign-on token. If single sign-on isn't set up on the server, or a token is out of reach, the request uses the server API key instead. A refusal of that key can come from the server's single sign-on settings.